The top-level `cache_control` field of `client.messages.create`, in the Claude API TypeScript SDK, switches on automatic caching when it is set to `{ type: "ephemeral" }`. Top level means that the field sits beside `model`, `max_tokens` and `messages`. Automatic caching is the simplest form of prompt caching, and under it the API caches the last cacheable block of the request.

```typescript
const response = await client.messages.create({
  model: "claude-opus-5-6",
  max_tokens: 16000,
  cache_control: { type: "ephemeral" },
  system: handbookText, // a long string reused across requests
  messages: [{ role: "user", content: "What does the handbook say about onboarding?" }],
});
```